**My code switches on the `type` of each API response. What value should I match after deleting a memory store?**

Match the string `"memory_store_deleted"`. When you delete a memory store through the Claude API's beta endpoint `DELETE /v1/memory_stores/{memory_store_id}`, the response is a `BetaManagedAgentsDeletedMemoryStore` object, and its `type` field carries that value:

```json
{
  "id": "id",
  "memory_store_id": "memory_store_id",
  "type": "memory_store_deleted"
}
```

To find out which store the confirmation refers to, read `memory_store_id`, since the `id` field is deprecated. A response of this type means that the store and all of its memories and versions have been deleted, which can't be undone.